**Q: Great news, our first module came back PROVEN from `modernize-verify`! So that counts as approved and signed off, yes?**

Not yet. In the Code Modernization plugin for Claude Code, a PROVEN verdict is evidence, not approval. `/code-modernization:modernize-verify` shows a blank sign-off block, and a named person has to sign `analysis/$system/VERIFICATION.md`, where `$system` is the name of your system. Claude does not approve anything that a person owns. Once the file is signed, the next step is either the next module in the brief or the harden command:

```
/code-modernization:modernize-harden $system
```

Before signing, the signer can read the statement of what the verification does not prove, which Claude shows along with the verdict.